The smallest Python change that gets stale tool output cleared from a Claude prompt is a pair of arguments to `client.beta.messages.create`:

```python
client = anthropic.Anthropic()

response = client.beta.messages.create(
    model="claude-opus-5-6",
    max_tokens=4096,
    messages=[{"role": "user", "content": "Find news on battery research"}],
    tools=[{"type": "web_search_20250305", "name": "web_search"}],
    betas=["context-management-2025-06-27"],
    context_management={"edits": [{"type": "clear_tool_uses_20250919"}]},
)
```

`betas` opts in to context editing, a beta feature of the Claude API. Because the edit supplies nothing beyond its type, each remaining option uses its default. The strategy turned on this way is tool result clearing, `clear_tool_uses_20250919`.